# File formats in Claude and what Claude reads from them

Uploads to Claude fall into two groups, documents and images. Ten document types are supported: PDF, DOCX, CSV, TXT, HTML, ODT, RTF, EPUB, JSON and XLSX. The last carries a condition, because an XLSX file can be uploaded only when code execution and file creation is enabled in the account. Four image formats are supported: JPEG, PNG, GIF and WebP.

Acceptance of a format doesn't mean that Claude sees everything inside the file. From documents other than PDFs, Claude extracts the text and nothing else. A DOCX report, an EPUB book or an HTML page may contain embedded images, and Claude can't read or interpret them. Asking about a diagram inside an ODT file therefore means asking about something outside the extracted text.

PDFs are treated differently, and the treatment depends on length. In a PDF of 100 pages or fewer, Claude analyzes the text together with visual elements such as images, charts and graphics. From 101 to 1000 pages, Claude processes only the text and leaves the visual elements unanalyzed.

Consider one sales chart delivered to a chat in four ways. Embedded in an RTF file, it is unreadable to Claude. Inside a 40-page PDF, it is analyzed along with the surrounding text. Inside a 250-page PDF, it is skipped, although the text is processed. Saved on its own as a PNG, it arrives in a supported image format.